**New to this: in what order do I swap a setup-created tunnel CA?**

*We gave our Claude Enterprise MCP tunnel no certificate, so setup made the CA. Where do I begin, and why is there a delete step?*

Once the tunnel has room for another certificate authority (CA), the procedure opens like this:

1. Print the old CA's fingerprint and record it.
2. Get a setup token, which an Owner creates for this tunnel under **Setup tokens**.
3. Delete the stored CA. This can't be undone.
4. Run setup immediately.
5. Verify that the stored CA signed the stored server certificate, then serve the new certificate.

The delete step exists because the setup component keeps any stored CA that it finds when it runs again.